During code review, an engineering manager sees that a teammate's handler for the Claude for Office add-in gives every response an expiry time "to keep things alive". The handler is a bootstrap endpoint, the hosted service that returns per-user JSON to the add-in, and this one returns only a static list of MCP servers. Should the expiry stay?

It should go. The field, `bootstrap_expires_at`, is an epoch timestamp that makes the add-in re-fetch the configuration before that moment. The claude-for-msft-365-install plugin's bootstrap command says to set it when vending short-lived tokens and warns: "Don't set it as a keepalive — if nothing in the response expires, the refetch is wasted." Here nothing expires, so the teammate can omit the field, and the configuration then lives until the taskpane reloads.